Citing sources, showing the math behind a result and pushing back on claims that the evidence doesn't support are behaviors that Anthropic attributes to Claude in research work, with no model version specified. Anthropic also lists hypothesis generation and testing, code writing, analyses on a lab's own data, and on-demand compute that ranges from a laptop up to hundreds of GPUs, and it says a group's research data remains the group's own. These claims appear on its page for the Claude Team plan for scientists.